The DualEntry plugin, listed on the Claude marketplace for DualEntry accounting data, lets users review bank-match suggestions. The listing gives the purpose of this review as speeding up reconciliation. Five banking tools are listed for the plugin: `list_bank_match_suggestions`, `create_bank_match`, `get_bank_match_status_counts`, `get_bank_transaction` and `list_bank_transactions`.